The command succeeded, yet the permission `cues:read` is nowhere in the reply. A developer at a stage-lighting rental firm had fed the credential settings to the `ant` CLI on standard input.

This is a known trap when creating a `wag` credential for workload authorization grants, the beta feature through which self-hosted Claude Managed Agents gets an agent an OAuth access token. Some `ant` releases drop `scope` from standard input with no error. When the response shows the sent scope or tenant as missing or `null`, the credential must be deleted and added again, this time with `auth` in the `--auth` flag:

```bash
ant beta:vaults:credentials create \
  --vault-id vlt_011CZkZDLs7fYzm3hXhGLUvx \
  --display-name Cues \
  --beta managed-agents-2026-04-01,self-hosted-2026-12-01 \
  --auth '{type: wag, mcp_server_url: "https://mcp.example.com/cues", scope: "cues:read"}'
```

The developer then checks the new response the same way.